Project ID and project number are used at different points when a platform gets access to Enterprise Frontier Safeguards (EFS, beta) on Claude models on Google Cloud (Google managed). The ID is entered when linking a project in the Verification Portal. The number goes in the approval request to the Anthropic account team, once for each project that will call Claude with EFS. This command prints it:

```bash
gcloud projects describe PROJECT_ID --format='value(projectNumber)'
```

Alongside the numbers, the request names the organization and says whether the platform will use its own encryption key.